**Decision guide: which AI Lawyer skill fits the request?**

The AI Lawyer plugin for Claude ships with five skills, named case-organization, contract-review, document-drafting, get-started and legal-research. A skill handles one type of task, and its description says when it is meant to be used. The questions below sort a request among four of them. The fifth, case-organization, deals with arranging work into cases.

**Is the user new, or blocked by the account?** The get-started skill applies when someone has just connected AI Lawyer, asks what it can do, or asks how to start. It also applies when a tool answers that the account has no active plan. Its job is to set up and try AI Lawyer after the connection is made.

**Is the question about the law itself?** Requests about what the law says, how a rule usually works, or what the options are in a legal situation go to legal-research. That skill researches the question with AI Lawyer and reports the answer along with its sources and its limits.

**Does the user want an existing document examined?** When the request is to review, check, summarize or explain a contract or other legal document kept in AI Lawyer, contract-review is the match. Its report covers what the document says, what is unusual and what is missing.

**Does the user want text written or changed?** A request to draft or write an agreement, contract, NDA, lease or similar document belongs to document-drafting. So does a request to change a clause in a drafted agreement. This skill drafts, revises and exports agreements with AI Lawyer.